**Q: New business owner here, with no accounting background. Can the QuickBooks plugin for Claude tell me how my business is doing and what money is coming in or going out?**

The Intuit QuickBooks Plugin for Claude is built to answer that kind of question from your QuickBooks financial data. It analyzes three areas: profitability, cash flow and balance sheet health. It also shows who owes your business money and which of your bills are coming due. Questions such as "Who owes me money?" or "Which bills are coming due?" fall directly within what the plugin covers.